`match: {}` is the catch-all entry that closes a list of per-team policies under `managed.policies` in Claude apps gateway's `gateway.yaml`. It restricts developers who belong to no listed team group to general model ids. If it is omitted, such a developer receives every model in the catalog, including the team ids, and can bill any team's Amazon Bedrock application inference profile.

```yaml
managed:
  policies:
    - match: {groups: [team-platform]}
      cli: {availableModels: [platform-claude-opus-4-8], enforceAvailableModels: true}
    - match: {}
      cli: {availableModels: [claude-opus-4-8, claude-sonnet-4-6], enforceAvailableModels: true}
```